After a merger, a restaurant point-of-sale company has menu-writing services spread across several clouds. An architect wants quicker text generation in all of them and needs to know where that is offered and what differs from place to place.

Fast mode, the premium-priced option for up to 2.5x higher output tokens per second, is supported on four platforms:

* Claude API
* Microsoft Foundry
* Claude Models on Google Cloud (Anthropic managed)
* Claude Models on Google Cloud (Google managed)

Availability depends on the model, so each service's model has to be checked against its platform.

Two platforms behave differently from the rest. Microsoft Foundry has separate fast mode model IDs ending in `-fast`, such as `claude-opus-5-5-fast`, and requests to those deployments leave out `speed` instead of setting `speed: "fast"`. On Claude Models on Google Cloud (Google managed), Google Cloud manages rate limits and quotas.